Amara's nightly job opens the web MCP Inspector through a deep link, a single URL whose parameters connect to a server and open a tool's widget. Some nights nothing happens, and she cannot tell whether the server was unreachable or the link itself was turned away.

One element answers both questions. Automation can poll `[data-testid="connection-status"]`, which exposes two attributes.

The first, `data-status`, tracks the connection: `disconnected`, `connecting`, then `connected` or `error`. The detail of a failure is in `data-error-message`.

The second, `data-deeplink`, reports what became of the link. Its value is `parsed`, `rejected` or `none`, where `rejected` means that a deep link was refused and `none` means that no deep link was given.

Amara's job now polls both instead of sleeping. It logs `rejected` as a refused link, and for a `data-status` of `error` it records the text from `data-error-message`.